Rehearsing before an important pitch meeting, choosing among several offers, going over one's own process aloud and coming up with new ideas are all tasks that Anthropic groups as hard to type through. For these, the company offers a spoken alternative that it calls "a sounding board that keeps up." The phrase, from an announcement dated July 23, 2026, refers to voice mode in the Claude apps.